**Worked example: matching a team's backlog to Factory**

Consider an engineering lead with four items on a list: a new feature, a bug fix, out-of-date documentation and a production incident. The lead wants to know which of them fall within what Factory, a software engineering platform on the Claude Marketplace, claims to handle. Factory does its work through Droids, its Claude-powered agents, which the Marketplace listing says understand codebases.

*The feature and the bug fix.* Both match the capability that the listing calls "Ship end-to-end work." Teams can delegate features and fixes, and the delegation runs through tested implementation, so testing is part of what is handed over.

*The documentation.* This also fits. Documentation is one of the activities across which Droids are said to execute work, alongside planning, coding, review, testing and incident response.

*The incident.* Incident response appears among the Droids' activities, and incidents come up again in a broader claim: according to the listing, Factory can automate the SDLC, the software development lifecycle, from planning and coding to review, incidents and more.

All four items therefore land inside the scope that the listing describes. The lead's remaining question is how the organization stays in charge once work is delegated to agents. Under the heading "Maintain control," the listing names approvals, policies and audit trails as the means by which an enterprise governs Factory's autonomous engineering.